Ravi is trimming a Role for `cma-dispatcher` and reasons that the object tracking each session only gets made, read and removed, so the permission to edit it can go. He asks a teammate to confirm before merging.

The permission has to stay. The object is the session handle: the SandboxClaim on the claim path (`-claim-mode sandbox_claim`), or the Sandbox itself on the direct path (`-claim-mode direct`). The dispatcher needs `patch` on that handle for the `anthropic.com/last-active` annotation. In practice that means `patch` on `sandboxclaims` for the claim path and on `sandboxes` for the direct path.

The annotation drives retention. With `-retention-days N`, the periodic sweep deletes a suspended claim whose `anthropic.com/last-active` value is older than N days, and a claim without a parsable annotation is never counted as old. A handoff that resumes a suspended sandbox stamps the annotation first.